Classifying a big backlog of product reviews is the sort of job that can run asynchronously, as one large batch of queries. Anthropic addressed such workloads on October 8, 2024, with an option that cut the cost by 50 percent in the Claude API. It was released in beta at that point, under the name Message Batches API.